**I'm embedding Zoom's Cobrowse SDK in a web page and suspect browser security rules are getting in the way. Is the Content Security Policy the only thing I need to look at?**

No, it's one of three. The Cobrowse SDK skill in the partner-built Zoom plugin, found in Anthropic's knowledge-work-plugins GitHub repository, has a "CORS and CSP" troubleshooting page that lists three checks for browser integrations. First, allow the required Zoom domains in your Content Security Policy (CSP). Second, avoid blocking the origins that the SDK and its scripts come from. Third, validate iframe embedding and cross-origin constraints. The page doesn't list the Zoom domains itself; it points readers to two Get Started references, one of them labelled official.